Exam week is coming for a secondary school's essay-feedback tool. All 300 papers should be marked under one unchanged configuration, yet the teachers keep refining the assistant's prompt, and they want practice essays to pick up those refinements right away.

Both needs map onto the `agent` parameter of session create in Claude Managed Agents (beta). Saved agents have versions, and two forms of `agent` select one without overriding any fields. A bare ID string resolves to the latest version, which suits practice mode. A reference object of type `agent` with `id` and `version` pins the session to the stated version, which suits the exam batch.

```python
# Python, passed to client.beta.sessions.create
agent="agent_abc123"                                          # practice: latest version
agent={"type": "agent", "id": "agent_abc123", "version": 7}   # exams: version 7
```

The developer can look up the existing versions with `client.beta.agents.versions.list` before choosing the number to pin.